Cowork scheduled tasks that run in the cloud appear in the Compliance API (Claude Enterprise only) as remote sessions, and each run's session has the same owner as its task. A task that a user creates in Cowork therefore produces user-owned sessions: `user` identifies that person, while `agent_id` and `started_by_user` are `null`. A `user_ids[]` filter naming the person matches them. A run either starts a new session or continues an existing one, and in the second case `created_at` still reports when the session began.